**A sign-in block that Claude for Government settings cannot lift**

Some sign-in failures occur upstream of Claude for Government, which means no change in Claude Desktop or in the Claude for Government portal has any effect on them. An agency that uses Microsoft Entra ID may have a Conditional Access policy restricting sign-in by browser, device, or location. When such a policy refuses an attempt, the result can differ between browsers. The user lands on a Microsoft page titled "You cannot access this right now".